The `404` error from the beta project tag endpoints has more than one cause. It is returned for a deleted claude.ai project, and the very same error is returned for a project in the new projects experience that is protected with trusted devices, meaning people can use it only on devices they registered as trusted. The reason is that an Admin API key isn't tied to a device. A `404` alone is therefore no proof of deletion.